# Server tools in Message Batches API requests

Server tools are all usable in requests sent through Claude's Message Batches API: web search, web fetch, code execution, MCP connectors, advisor and tool search. Batched requests can also use vision, system messages, multi-turn conversations and extended thinking. Within tool use there is one exception, Async tools, which are not available in batch requests. Including the `wait_20261101` tool or `status` on a `tool_result` block returns a validation error.